A saved checkpoint, meaning one your verifier stored during an earlier run against the Access Transparency transparency log (beta), faces a lighter signature rule than a fresh one. It passes with a single valid signature, as long as that signature comes from a key that was signing at the time you saved it. A checkpoint newly fetched from the Compliance API, by contrast, needs a valid signature from every required key. A checkpoint is the log's signed statement committing to all entries so far.